Every time Claude needs to get into his parts supplier's website, mechanic Luis types the same username and password by hand. A friend mentioned a "Save for next time" checkbox, but Luis never sees one.

That checkbox belongs to saved logins, a beta feature rolling out gradually on Claude's Pro, Max, and Ultra plans in the US. It can be missing for a few reasons. The site may be one that can't be saved, in which case Claude doesn't offer the option. The rollout may not have reached his account yet. Some browsers and older apps also can't use passkeys for this feature, so updating or using Claude on the web is worth trying. The platform matters too: saved logins don't work yet in Claude for Android, Claude for Windows, or Claude in Chrome, and they're available only while he's in the US.